**The Architecture of Claude Agent in JetBrains IDEs**

Claude Agent, the coding agent that JetBrains integrated into its IDEs, can be understood as a foundation supplied by Anthropic joined to an interface and a connection supplied by JetBrains. Anthropic's case study on JetBrains describes both sides.

The foundation is the Claude Agent SDK, Anthropic's software development kit for agents and the same underlying technology that powers Claude Code. By building on it, JetBrains uses the foundational building blocks that make Claude Code effective. There are four of them: context management, file operations, tool calls and code execution. Through Claude Agent, all four are native within JetBrains IDEs.

On the JetBrains side, the agent operates directly within the AI Chat interface. It reaches IDE functionality through the JetBrains MCP server, which serves as the link between the agent and the IDE's features. With this arrangement, developers can navigate codebases, execute searches and apply refactorings without switching contexts.

Denis Shiryaev, Group Product Manager at JetBrains, tied the design to Claude Code's standing. "Claude Code has earned broad recognition among professional developers," he said. He added that developers can now use Claude's agentic capabilities, "the same ones that make Claude Code so effective," to accomplish high-value tasks directly inside JetBrains. His claim follows the architecture: the SDK under Claude Code is also the SDK under Claude Agent.